"Making Claude a better electrical engineer" is an article that Anthropic published on December 12, 2025. It describes a joint initiative between Anthropic and Diode Computers, a company that designs and manufactures custom circuit boards with AI. The initiative set out to understand and improve Claude's ability to auto-generate reference designs for circuit boards. A reference design shows which components a chip needs to be operational and how they are wired up.